**Saved monthly project totals may not match a later query**

A team that stores last quarter's per-project or per-tag numbers might see different figures when querying those months again. In the Usage and Cost Analytics API on Claude Platform (beta, `analytics-usage-cost-2026-08-24`), this can happen to usage from before December 15, 2026 (UTC) that originally had no project. Such usage can enter a project, switch projects, or drop into the no-project rows, and its tag value follows: it becomes whatever the new project carried when the usage happened. The cause is recalculation of that past month's split by project.